A newsroom developer wants article pieces for her Claude API tool that never stop mid-sentence, but the articles have no headers to split on.

Sentence-based chunking fits this RAG (Retrieval Augmented Generation) pipeline. It splits text into sentences with a regular expression and groups them into chunks with optional overlap. In Python:

```python
import re

def chunk_by_sentence(text, max_sentences_per_chunk=5, overlap_sentences=1):
    sentences = re.split(r"(?<=[.!?])\s+", text)
    chunks = []
    start_idx = 0
    while start_idx < len(sentences):
        end_idx = min(start_idx + max_sentences_per_chunk, len(sentences))
        current_chunk = sentences[start_idx:end_idx]
        chunks.append(" ".join(current_chunk))
        start_idx += max_sentences_per_chunk - overlap_sentences
        if start_idx < 0:
            start_idx = 0
    return chunks
```

The pattern splits on whitespace after a period, exclamation mark or question mark. The defaults put up to 5 sentences in each chunk with 1 sentence of overlap, so each new chunk starts four sentences after the previous one began.